**Adding caching to a Claude call that uses a string system prompt**

Python code that already passes its system prompt to Claude as a plain string can gain prompt caching without being restructured into a list of blocks. The string stays as it is, and `cache_control` is added as a sibling argument of `system` and `messages`. That top-level placement is automatic caching, which caches the last cacheable block.

```python
system_text = "You are an expert on this large document..."

response = client.messages.create(
    model="claude-opus-5-6",
    max_tokens=16000,
    system=system_text,
    cache_control={"type": "ephemeral"},
    messages=[{"role": "user", "content": "Summarize the key points"}]
)
```